Daniel builds a research assistant in Python with the Claude Agent SDK. Some of its tools he wrote himself, while others are built in or come from MCP (Model Context Protocol) servers. He wants security checks on both kinds, and on the prompts that users send in.

The Arcjet plugin in the Claude marketplace has a skill for this, `integrate-arcjet-guard-claude-agent-sdk-py`, which integrates Arcjet Guard into the Python Claude Agent SDK. The listing describes two mechanisms. Tools that Daniel authored with `@tool` are wrapped with `guard_tool`. The rest goes through `guard_hooks`, which is used at two points: `UserPromptSubmit` for inbound prompts, and `PreToolUse` for built-in and MCP tools that have not been wrapped. His own tools therefore get the wrapper, while the unwrapped tools and incoming prompts are handled by the hooks.